A training consultant named Felix needs to hand a client the product quiz he built with Claude, and the client wants a file. The quiz is a custom artifact, an interactive page Claude built for him. It saves each person's answers and uses Claude inside the page to give feedback.

Felix can export it by opening the artifact's title menu, choosing Export and picking HTML.

He should set expectations before sending it. In the exported copy, three kinds of parts stop working: those that save entries, those that use Claude, and those that use connected tools. For his quiz, that means answers are no longer saved and Claude's feedback is gone. If the client needs software running outside Claude, the other route is to ask Claude for the artifact's code and build the full version in Claude Code.